Without financial statements (a 10-K or equivalent), modeling is supposed to stop until they are obtained. Acceptable inputs come in three forms: a public company's latest 10-K and recent 10-Qs from SEC EDGAR, a private company's statements or estimates, or a user-provided file holding 3-5 years of clean income statement, cash flow and balance sheet history. Company research from Task 1 adds business context but is optional. These are the input verification rules Claude is given in Task 2 of the initiating-coverage skill, part of the equity-research plugin in anthropics/financial-services.